**`renewal-watcher`**

`renewal-watcher` is the Claude Managed Agent template that corresponds to the commercial-legal plugin in Anthropic's anthropics/claude-for-legal repository. It monitors a contract repository (Ironclad) for renewal and cancel-by deadlines. The steering event, meaning the message that directs its session, is written like this:

```
Scan renewals <X>–<Y> days out, flag playbook deviations
```

Its leaf workers, the subagents that the orchestrator calls, are repo-reader, deadline-calculator and alert-writer. Only alert-writer holds `Write`.